Halfway through a refactor, a freelance web developer hits his claude.ai usage limit and Claude Code pauses the task. He goes off to do invoicing and sets a phone alarm for a guessed restart time.

A hook gives him the real moment. Hooks are shell commands that Claude Code runs on events, and the `Notification` matcher `quota_auto_resume_fired` fires when Claude Code continues a task that a claude.ai usage limit paused. That happens at the reset, or sooner when something he does in Claude Code during the wait makes usage available again, such as adding usage credits, upgrading his plan, or switching models, subject to a model-setting exception. The matcher requires Claude Code v2.1.234 or later.

On his Linux desktop, he adds this to `~/.claude/settings.json`:

```json
{
  "hooks": {
    "Notification": [
      {
        "matcher": "quota_auto_resume_fired",
        "hooks": [{ "type": "command", "command": "notify-send 'Claude Code' 'Task resumed'" }]
      }
    ]
  }
}
```